# Email to a product manager: what the eval report will contain

Subject: The report for our Claude assistant eval

Hi Dana,

You asked for a dashboard mock-up. We are not writing our own HTML index for the results. The Claude API skill that we use to build the eval supplies two report builders in `shared/evals/report/`, and the report one of them produces is the deliverable. Both take the same input, the flow directory `.claude/hillclimb/<flow>/` where our results are stored, and both write the same `trajectory/scores.tsv`.

Expect the output of `build-report-lite.mjs`, because that builder is always extracted with the skill. It produces a single static page, `report.html`. You will find a summary for each variant (a variant is one version of the assistant, such as `baseline` or `v1`) and a table of test cases that you can sort. Its columns are the primary metric per variant, the split, the tags and the prompt. Every case links to its trace file, which holds the transcript. The page itself contains no transcripts and no charts.

The richer option is `build-report.mjs`, the full viewer. Its sortable table shows the score for every metric along with side-channel columns. Transcripts open on click, with tool calls and attachments rendered, and it adds per-round diffs and trend charts. Please don't plan around it: the script and its `lib/` folder are not extracted with the skill, so the full viewer is usually absent.

If you need something the lite report lacks, such as a chart, tell me. It can be built as an extra page beside `report.html`, never as a replacement for it.

Sam